**`include_default=true` when tracing a storage failure**

`include_default=true` is the parameter to set on the Claude Admin API request that lists workspaces when you need the workspaces affected by a failed customer-owned storage bucket. Send the request with the `anthropic-beta: efs-2026-10-01` header. In the results, inspect the `external_storage_id` fields under `inference_data_privacy` and look for the bucket's ID, which starts with `estrg_` and arrives as `data.id` in the beta organization webhook event `external_storage.failed`.